**Q: I'm about to create an encryption key for a Claude Platform on AWS workspace. What does it have to look like?**

Customer-managed encryption keys (CMEK) on Claude Platform on AWS must meet four conditions:

1. **Provider:** the key lives in AWS KMS. Keys from Google Cloud KMS or Azure Key Vault cannot be registered.
2. **Type:** it is a single-region KMS key.
3. **Location:** it sits in the same AWS account and the same region as the workspace you attach it to.
4. **Policy:** its key policy grants access to the service principal `aws-external-anthropic.amazonaws.com`.

Review the policy carefully, because a mistake in it shows up when you attach the key to the workspace, not when you register it.